**Several long answers ran out of tokens mid-sentence. That's a harness failure, so they belong in `errors.jsonl`, yes?**

They stay in `results.jsonl`. In evals following the `/claude-api build-eval` layout, each row carries a `stop_reason` and a `status`. The status is `ok` for a normal response and `truncated` when Claude's response hit `max_tokens`, so set `"status": "truncated"` on those rows and keep their `stop_reason`.

The report treats such rows specially: it counts them but leaves them out of the means. A clipped answer is therefore not scored as a wrong one, and you can still see how many there were. `errors.jsonl` is for a different group, the attempts that failed before producing a scorable output, such as tool exceptions or grader crashes.